# Claude Desktop managed configuration in April and May 2026

Claude Desktop records its managed configuration keys by the release in which they first shipped. A key has an MDM name, used for plist or registry deployment, and many keys were published with an equivalent JSON shape for local-file or bootstrap remote configuration. Five releases from spring 2026 illustrate how the two forms relate.

On 2026-04-21, v1.3834.0 brought `disableDeploymentModeChooser`, a boolean whose job was to disable Claude.ai sign-in. Eight days later, v1.5354.0 (2026-04-29) extended OpenTelemetry support with `otlpResourceAttributes`, an object of resource attributes. In JSON the flat MDM name became a path, `otlp.resourceAttributes`.

The Bedrock additions in v1.6259.0 (2026-05-05) followed the same pattern. Four string keys described an AWS SSO sign-in, and each had a shorter JSON name under `inference.credential`:

| MDM key | JSON field | Meaning |
| - | - | - |
| `inferenceBedrockSsoStartUrl` | `ssoStartUrl` | AWS SSO start URL |
| `inferenceBedrockSsoRegion` | `ssoRegion` | AWS SSO region |
| `inferenceBedrockSsoAccountId` | `ssoAccountId` | AWS SSO account ID |
| `inferenceBedrockSsoRoleName` | `ssoRoleName` | AWS SSO role name |

Handling of claude:// links came under administrator control on 2026-05-08, when v1.6889.0 shipped the boolean `disableDeepLinkRegistration` to disable deep-link handling. The organization banner followed on 2026-05-12, when v1.7196.0 added one key, the object `banner`.

The two booleans in this sequence, `disableDeploymentModeChooser` and `disableDeepLinkRegistration`, both disabled something. The two objects, `otlpResourceAttributes` and `banner`, carried structured values.